Claude Opus 5.6 has its own recommended `max_tokens` floors for on-demand compaction, the Claude API beta in which a request with the `compaction` parameter returns a summary. The model writes long summaries, so use 16,000 or more. At the `xhigh` or `max` effort level, use 64,000 or more and stream the response.

```python
summary = client.beta.messages.create(
    model="claude-opus-5-6",
    max_tokens=16000,
    betas=["compact-2026-09-04"],
    messages=history,
    compaction={"type": "summarize"},
)
```